`--plugin-dir` and `--plugin-url` are the two Claude Code flags that load a plugin for one session. Plugins loaded this way are called session-only plugins, and `claude plugin list` shows them when the flag is passed in the same command as the listing. They appear under the heading `Session-only plugins (--plugin-dir / --plugin-url):`.

```bash
claude --plugin-dir ./my-plugin plugin list
```